**Q: `billing_tools` or `billing-tools` as the route name on a Claude Enterprise MCP tunnel? Does it matter?**

Pick `billing-tools`. The route name is the subdomain in the connector URL that you add in claude.ai, and a wildcard certificate doesn't cover a name with an underscore in it. With `billing_tools`, Anthropic rejects the proxy's certificate, and the MCP tunnel proxy logs `tls handshake failed` for every request to that route. Hyphens avoid the problem. Choosing well up front also saves rework: the connector URL changes with the route name, so fixing an underscore later means renaming the route, applying the change, and adding the connector with the new URL.